**Anthropic Java SDK 2.66.0**

Version 2.66.0 of the Anthropic Java SDK (2026-09-28) made cache diagnostics generally available, exposed as `diagnostics` on both `Message` and `MessageCreateParams`. It added the `between_tools` thinking type. Workspace rate limits gained `include_inherited` and `source`, and the Managed Agents events list filter gained typed event type values. Support for `claude-sonnet-5-5` was part of this release too.